**Stopping early when the API key is missing**

To keep the API key out of the code and fail immediately when it is absent, the Claude Cookbook notebook "Claude Skills for financial applications" (October 15, 2025) stores the key in a `.env` file one directory above the working directory. `load_dotenv` loads that file, `os.getenv("ANTHROPIC_API_KEY")` fetches the value, and an empty result triggers a `ValueError`. Only a key that passes this check is handed to the Anthropic Python SDK's `Anthropic` client:

```python
from anthropic import Anthropic

client = Anthropic(api_key=API_KEY)
```